"Claude with Amazon Bedrock", the Claude Academy course on integrating and deploying Claude through Amazon Bedrock, teaches learners to build evaluation frameworks for prompts. It uses two grading approaches for this: model-based grading and code-based grading. Building such frameworks is one of the abilities the course says a learner will have by the end.